`slack_alias` is an optional field of the `ccr_agent_created` activity, which GET `/v1/compliance/activities` in the Claude API returns for a newly created Claude Code agent. It holds the Slack trigger word that routes mentions to the agent. An empty value has its own meaning: the agent responds to bare "@Claude" mentions. The field is omitted altogether when the agent is not addressable from Slack.